A freelance developer, Tomás, wants his contract-review tool to have a long document ready before the lawyer finishes typing a question. He first considered sending a dummy question and discarding a full answer, which seemed wasteful.

Speculative prompt caching on the Claude API needs only a 1-token request. While the user types, send the large context with `max_tokens` set to 1 and mark that content with `"cache_control": {"type": "ephemeral"}`. The real request later reads the context from the warm cache. In Python with the Anthropic SDK:

```python
from anthropic import AsyncAnthropic

client = AsyncAnthropic()
initial_message = {
    "role": "user",
    "content": [{
        "type": "text",
        "text": contract_text,
        "cache_control": {"type": "ephemeral"},
    }],
}
await client.messages.create(
    model="claude-sonnet-5-5",
    messages=[initial_message],
    max_tokens=1,
)
```

The follow-up request has to carry exactly the same context to get a cache hit.